An e-commerce catalog tool assigns categories and attributes with a model that plainly struggles on ambiguous products. Its developer wants to know whether letting it consult a stronger Claude model would be money well spent.

Teams of models rarely win a cost-reduction search, but a genuinely weak executor is a documented exception that earns a preflight check. The executor is the model doing the work, and an advisor is a model it receives guidance from. Advisors pay off when the executor sits below the lead model's tier. The benefit has a floor, so it doesn't extend to executors of any weakness whatever.

The developer first uses eval scores to confirm that the executor really is weak, then measures the advised setup on that same eval. It is adopted only if it beats the best single-model cost and score reachable by changing model and effort.